Three actions address a Claude API 400 `invalid_request_error` ending in `block_binding: Extra inputs are not permitted`: supply the missing beta header, switch thinking on, or take the field out of the request. The field is `thinking.block_binding`, which on Claude Sonnet 5.5 and Claude Haiku 5.5 functions only alongside adaptive thinking, as in this request fragment:

```json
{"thinking": {"type": "adaptive", "block_binding": {"prefix_mismatch_behavior": "drop_block"}}}
```

The error appears when that field is sent without its beta header, which is named `thinking-binding-controls-2026-08-01`.